**Querying TRES settings that need sub-fields**

To read reconciliation time windows in TRES Finance, a GraphQL query has to name `beforeRange` and `afterRange` inside `simpleMatchingStrategies`:

```graphql
query {
  admin {
    orgName
    organizationSettings {
      simpleMatchingStrategies {
        beforeRange
        afterRange
      }
    }
  }
}
```

Four more settings are objects or lists, not scalars, and need the same expansion. Proof of funds client config takes `organizationName` in `proofOfFunds`. NetSuite currency mapping takes `currency` and `internalId` in `netsuiteCurrencySymbolToInternalId`. Custom per-asset pricing sources take `assetName` and `pricingApiSource` in `pricingApiSourcePerAsset`. Fiat-equivalent stablecoins take `assetName` and `currency` in `peggedStableCoinsToFiat`. The `tres-settings-management` skill in the TRES Finance plugin for Claude Code calls these nested fields.